Having Zero Data Retention enabled or the HIPAA configuration applied keeps a Claude organization from using Code Review, the feature that has Claude review pull requests on GitHub, even on a Team or Enterprise plan. Organizations with customer-managed encryption keys (CMEK) can't use it yet either. Separately, Anthropic's Business Associate Agreement (BAA) doesn't extend its coverage to Code Review.